`client.messages.create` on an `anthropic.Anthropic()` client handles vision requests in the Python SDK, with the usual `model`, `max_tokens` and `messages` arguments. The user message's `content` is a list of blocks: an `image` block holding a `source` object, followed by a `text` block. Switching among base64, URL and Files API images changes only `source`. The URL variant shown here is unavailable on Amazon Bedrock and Claude Models on Google Cloud (Google managed), which take base64 only.

```python
import anthropic

client = anthropic.Anthropic()
message = client.messages.create(
    model="claude-opus-5-6",
    max_tokens=1024,
    messages=[
        {
            "role": "user",
            "content": [
                {
                    "type": "image",
                    "source": {
                        "type": "url",
                        "url": "https://platform.claude.com/docs/images/vision-example.jpg",
                    },
                },
                {"type": "text", "text": "Describe this image."},
            ],
        }
    ],
)
print(message)
```